**Testing that a disallowed bash call is stopped**

Showing that only allowed bash commands run in a Claude Code slash command requires a case that is expected to be refused. The approach is to permit one tool in the frontmatter and then call a different one inline:

```markdown
---
description: Test forbidden command
allowed-tools: Bash(echo:*)
---

Trying forbidden: !`ls -la /`
```

The test passes when the call is blocked or fails, with permission denied or some other suitable error. In the testing-strategies reference of plugin-dev's command-development skill, this example is `.claude/commands/test-forbidden.md`, run as `/test-forbidden`.